**Sending one ticket to Claude Haiku 5.5 for a label**

Classifying an insurance support ticket takes a single request: one user message containing the prompt, a `max_tokens` value of 4096, a stop at `</category>`, and the model ID `claude-haiku-5-5`. The `prompt` variable holds the category definitions, the ticket, and the instruction to answer in category tags. In the Claude Cookbook guide "Classification with Claude", the `simple_classify` function makes this request through `client.messages.create` in the Anthropic Python SDK.

```python
import os
import anthropic

MODEL = "claude-haiku-5-5"
client = anthropic.Anthropic(api_key=os.getenv("ANTHROPIC_API_KEY"))

response = client.messages.create(
    messages=[{"role": "user", "content": prompt}],
    stop_sequences=["</category>"],
    max_tokens=4096,
    model=MODEL,
)
```